Identical short prompts can produce different caching results on two Claude models. One that never cached may begin to after a migration, and one that cached reliably may stop. Every model change on the Claude API should therefore include a fresh check of prompts with short prefixes. The cause is that prompt caching applies a length threshold defined separately for each model, the minimum cacheable prefix.